**How to resubmit refused batch requests with the Claude Python SDK**

Use these steps when a Claude Message Batch has ended and some of its requests were declined by a safety classifier.

1. Put the ID of the ended batch in the `MESSAGE_BATCH_ID` environment variable.
2. Load the original prompts, keyed by `custom_id`. Batch results omit the original request, so this lookup is how the text is recovered.
3. Loop over `client.messages.batches.results(batch_id)` and keep entries whose result type is `succeeded` and whose stop reason is `refusal`.
4. Build a new request for each one, reusing its `custom_id` and naming another model in `params`.
5. Create the second batch only if the list has something in it, then read the new ID from `batch.id`.

```python
client = anthropic.Anthropic()
batch_id = os.environ["MESSAGE_BATCH_ID"]
prompts = {
    "question-1": "How do I prevent buffer overflows in C?",
    "question-2": "What does a firewall do?",
}

retries: list[Request] = []
for entry in client.messages.batches.results(batch_id):
    result = entry.result
    if result.type == "succeeded" and result.message.stop_reason == "refusal":
        retries.append(
            {
                "custom_id": entry.custom_id,
                "params": {
                    "model": "claude-opus-4-8",
                    "max_tokens": 1024,
                    "messages": [
                        {
                            "role": "user",
                            "content": prompts[entry.custom_id],
                        },
                    ],
                },
            }
        )

if retries:
    batch = client.messages.batches.create(requests=retries)
    print(batch.id)
```

Here the second model is `claude-opus-4-8`. The example's `params` are minimal: a model, `max_tokens` and one user message. Real requests that carry more settings need a review before resubmission, because those settings must fit the model receiving the retry. Thinking blocks already in the conversation history can remain there.